**Gateways that change `tool_use` IDs**

An LLM gateway has to relay the `tool_use` IDs in a response exactly as the upstream sent them for Claude Code auto mode's server-side checks to work. Several other values must pass through as well, such as `safeguards` and `safeguard_results`, but the IDs move to the front of the list in one situation. They are the item to compare first, on both sides of the gateway, when developers report the message `Auto mode couldn't check this action`.